An internal tool at an architecture firm needs three chores done from Rust: put a document on Anthropic's API, show what has been stored so far, and clear out old items. Its developer has been running hand-written HTTP requests for each.

The Anthropic Rust SDK (`anthropic-sdk-rust`) handles all three through the files accessor, `client.files()`:

- `upload(FileUploadParams)` calls `POST /v1/files` and returns `FileMetadata`.
- `list(FileListParams)` calls `GET /v1/files` and returns `Page<FileMetadata>`.
- `delete(FileDeleteParams)` calls `DELETE /v1/files/{file_id}` and returns `DeletedFile`.

```rust
// params is a FileUploadParams
client.files().upload(params).await
```

The method that adds a file is named `upload`, not `create`. Uploading and listing both work with `FileMetadata`, while deletion answers with the separate `DeletedFile` type.